A site reliability engineer suspects that someone edited the connection settings for the company's own GitLab server, which syncs its plugin marketplaces. He needs the old value of whatever changed so that he can put it back.

The Claude Compliance API feed (`GET /v1/compliance/activities`) records `gitlab_configuration_updated` (object `GitlabConfigurationUpdated`) when an organization admin updates a self-managed GitLab configuration. Changes appear as previous/new pairs: `previous_display_name` and `display_name`, `previous_is_active` and `is_active`, `previous_port` and `port`. A pair is recorded only for a setting that changed in that update, so the activity is not a full snapshot of the configuration. An excerpt with sample ports, for an update that moved the port:

```json
{
  "type": "gitlab_configuration_updated",
  "previous_port": 8443,
  "port": 9443
}
```

Here the value to restore is `previous_port`.